A support manager at a home appliance brand has been asked to plan a new self-service site for customers. First he wants to know which portals the company already runs on Salesforce and what ready-made starting layouts he could pick from.

The skill that fits is sf-experience-cloud, included in the Cirra AI Salesforce Admin plugin in the Claude marketplace. The listing calls it a "Salesforce Experience Cloud site expert". It is meant for use whenever someone wants to list or inspect Experience Cloud sites, a category that the listing illustrates with communities, portals and help centers.

Listing the sites answers his first question about what exists, and inspecting one gives a closer look at it. For his second question, the same skill is used to see which Experience Builder templates are available.